The Files API retrieves the deliverables of a Claude Managed Agents (beta) session, which the agent writes to `/mnt/session/outputs/` inside the sandbox. Retrieval has two steps: list files with `scope_id` set to the session ID, then download by file ID. Filtering on `scope_id` requires the `managed-agents-2026-04-01` beta header on the list request. In the Python SDK the call goes through the `beta` namespace and passes the header explicitly:

```python
files = client.beta.files.list(scope_id=session.id, betas=["managed-agents-2026-04-01"])
```